Because the job that writes a review report has executed the pull request's code, the pull request review crew in anthropics/claude-quickstarts does not trust that report on its next run. File sizes and every finding's name, path and patch get checked, and old tests run only in the sandbox. Findings may be added from it, but the required number of approvers cannot drop. A first run, or one whose previous report is past the 30-day retention, covers the entire pull request. The mark points to the run that saved the report, an artifact called `crew-report`.